Location decides whether an organization can supply its tax number while signing up for a Claude Team plan. Some organizations are given a place to enter it during signup, and others may never see one. The entry in question is the Tax or VAT ID, and Anthropic presents it as something a Team plan customer may be offered depending on where the organization is located.